Keeping context from leaking across clients or matters is the purpose of matter workspaces in Anthropic's Corporate Counsel Plugin: every client or matter is isolated from the others. The feature is meant only for private practices that serve multiple clients. Workspaces are handled with the new, list, switch, close and none options of this command:

```
/corporate-legal:matter-workspace
```